**Finding out which Claude models are available**

A developer who wants to see which models are available on the Claude platform can ask the beta Models API for a list by sending a GET request to `/v1/models`. When the interest is in a single model rather than the list, the model's identifier goes at the end of the same path, which gives `GET /v1/models/{model_id}`. The reference calls the listing operation List Models and the single-model operation Get a Model.